**Q: Subagent runs, but its text and thinking never reach my message loop. Python Agent SDK. Why?**

Claude Code omits the text and thinking blocks of a subagent that runs in the foreground unless you ask for them. The switch is `forward_subagent_text` in `ClaudeAgentOptions`, which defaults to `False`. Setting it to `True` forwards subagent text and thinking blocks in the message stream.

```python
from claude_agent_sdk import ClaudeAgentOptions

options = ClaudeAgentOptions(forward_subagent_text=True)
```

Check your installed version first: the option requires Python Agent SDK 0.2.140 or later. Nested subagents and skills with `context: fork` come with their own Claude Code version requirements.